To move YUV-to-RGB colour conversion onto the GPU when showing Zoom Video SDK video on Linux, each plane of a frame can become its own OpenGL texture. The Y plane is uploaded at full width and height, and the U and V planes at width/2 and height/2, each through `glTexImage2D` in `GL_LUMINANCE` format. A shader call then produces RGB. The Zoom plugin's Linux guide does this inside `onRawDataFrameReceived` of an `IZoomVideoSDKRawDataPipeDelegate` class named `OpenGLVideoRenderer`. The V plane step and the shader call look like this:

```cpp
glBindTexture(GL_TEXTURE_2D, vTexture_);
glTexImage2D(GL_TEXTURE_2D, 0, GL_LUMINANCE, 
            width/2, height/2, 0, GL_LUMINANCE, GL_UNSIGNED_BYTE, 
            data->GetVBuffer());

// Use shader to convert YUV to RGB on GPU
RenderWithYUVShader();
```